Five minutes without data is the point at which a started stream fails by default in the Anthropic Ruby SDK. An application can pick a different number of seconds, or pass `nil` so that no such limit applies, either on the client or for one request through `request_options`. The option to set is `stream_idle_timeout`.

```ruby
anthropic = Anthropic::Client.new
stream = anthropic.messages.stream(
  max_tokens: 1024,
  messages: [{role: "user", content: "Say hello there!"}],
  model: Anthropic::Model::CLAUDE_OPUS_5_6,
  request_options: {stream_idle_timeout: nil}
)
```